A more secure working environment for developers, with Claude acting more autonomously and asking for permission less often, was the goal of two Claude Code features that Anthropic introduced on October 8, 2025. The first was a sandboxed bash tool and the second was Claude Code on the web. Each relies on sandboxing, in which Claude works inside pre-defined boundaries. Anthropic presented the pair in an article titled "Beyond permission prompts: making Claude Code more secure and autonomous".